**Worked example: turning a spreadsheet into a PDF report with Claude's code execution tool**

Suppose an application asks Claude, through the Claude API, to summarize an Excel workbook and return a PDF. The code execution sandbox has no internet access and blocks outbound requests, so nothing can be installed during the run. The job depends on what ships in the container.

The file-processing libraries are pyarrow, openpyxl, xlsxwriter, xlrd, pillow, python-pptx, python-docx, pypdf, pdfplumber, pypdfium2, pdf2image, pdfkit, tabula-py, reportlab[pycairo] and Img2pdf. Here, openpyxl can read the workbook and reportlab can produce the PDF.

First, Claude writes a script with the `text_editor_code_execution` sub-tool. The create result has a single field that reports whether the file existed beforehand:

```json
{
  "type": "text_editor_code_execution_create_result",
  "is_file_update": false
}
```

If the script needs a fix, an edit returns `text_editor_code_execution_str_replace_result` with `old_start`, `old_lines`, `new_start`, `new_lines` and a diff in `lines`. Viewing the script returns `text_editor_code_execution_view_result` with `file_type`, `content`, `num_lines`, `start_line` and `total_lines`.

Next, the `bash_code_execution` sub-tool runs the script and copies the report into `$OUTPUT_DIR`, the directory whose files are returned:

```bash
python /tmp/make_report.py && cp /tmp/report.pdf "$OUTPUT_DIR/" && ls "$OUTPUT_DIR"
```

The application then reads the `bash_code_execution_result`. A `return_code` of 0 means success, with printed output in `stdout`. A non-zero code means failure, and `stderr` carries the messages. The `content` list has an entry for the PDF, and its `file_id` retrieves the report with the Files API.